**Pre-launch checklist: a web research coordinator with `self` and workflows enabled**

Run through these items before shipping a Claude Managed Agents (beta) research agent, written with the Python SDK, that delegates to copies of itself through a `{"type": "self"}` roster entry and can also start workflow runs for work with many pieces.

1. **The definition is complete.** `client.beta.agents.create` receives a `name` such as `"Research assistant"`, a `model` such as `"claude-opus-5-6"`, a `system` prompt, `tools`, a `multiagent` block and a `description`.
2. **The description names a copy's purpose.** A suitable wording is "Researches a question end to end. A copy can be spawned to own one well-scoped sub-question."
3. **The prompt covers delegation.** It tells the agent to give every independent sub-question to a copy, one self-contained task each, and afterwards to verify and combine the reports.
4. **The prompt covers runs.** A further sentence says to start a workflow run when a request requires dozens of sources read in parallel.
5. **Web tools are switched on by name.** `web_fetch` and `web_search` appear in the toolset's `configs`, and `default_config` sets the default permission policy:

```python
tools=[{"type": "agent_toolset_20260401",
        "default_config": {"permission_policy": {"type": "auto"}},
        "configs": [{"name": "web_fetch", "enabled": True},
                    {"name": "web_search", "enabled": True}]}]
```

6. **Each setting is on the right call.** `multiagent` sits on the agent. `client.beta.sessions.create` then starts the session with `agent=agent.id`, `environment_id=env.id` (an existing environment), `async_tools={"type": "enabled"}` and a `budget`, whose amount is in cents (`"500"` is $5).
7. **The work really splits.** An agent that answers one question at a time, such as a support agent, should not get a roster of extra solvers or checkers that redo the same answer, because every extra pass multiplies the cost of each answer.